A strategy consultant advising a retail bank has to recommend where an AI program should begin, and the client wants to know what a peer chose first. Anthropic's guide "Claude for the financial industry" gives one example. According to the guide, Commonwealth Bank of Australia is building its AI transformation on Claude, and its early focus is on two areas: fraud prevention and customer service enhancement. The consultant can present these as that bank's starting priorities, because the guide describes them as an early focus of work still under way. The bank's Chief Technology Officer, Rodrigo Castillo, named the same two areas when quoted in the guide, calling fraud prevention and customer service enhancement critical areas for transformation.